**A 70/30 speaker-and-gallery layout**

Seventy percent of the height goes to the active speaker at the top, and the remaining 30% at the bottom is split horizontally into equal-width gallery tiles. That is the example layout in the partner-built Zoom plugin (anthropics/knowledge-work-plugins) for Custom UI mode of the Zoom Meeting SDK for Windows. The gallery geometry comes from two lines:

```cpp
int galleryTop = (int)(height * 0.7);
int elemWidth = width / galleryCount;
```

All positions should be recomputed and re-applied through `SetPos` whenever the video container receives `onLayoutNotification(RECT wnd_client_rect)`.